# Worked example: a multi-batch dataset for scVI

A researcher has a multi-batch dataset loaded as the AnnData object `adata`, with raw counts already stored in `adata.layers["counts"]`. She follows the data preparation reference of the scvi-tools skill in Anthropic's Bio-Research plugin.

Her first attempt keeps every gene and ends in a memory error. The reference traces memory errors to having too many genes and advises subsetting to highly variable genes (HVGs) first. She selects them with awareness of batch and then subsets:

```python
sc.pp.highly_variable_genes(
    adata,
    n_top_genes=2000,
    flavor="seurat_v3",
    batch_key="batch",  # Your batch column
    layer="counts"      # Use raw counts
)
adata = adata[:, adata.var['highly_variable']].copy()
```

This code touches both fields that the reference recommends without requiring: `adata.obs["batch"]`, which holds batch or sample identifiers, and `adata.var["highly_variable"]`, the boolean mask that marks HVGs.

Next she registers the data for scVI but mistypes the batch column's name, and the error reads "batch_key not found". A wrong column name is the cause the reference gives for this message, and its fix is to check `adata.obs.columns`. Doing so shows that the column is called `batch`, so she corrects the call:

```python
scvi.model.SCVI.setup_anndata(
    adata,
    layer="counts",
    batch_key="batch"  # Column in adata.obs
)
```

To review what has now been registered for scVI, she runs the check that the reference provides:

```python
scvi.model.SCVI.view_anndata_setup(adata)
```